Before a negotiation, deal counsel Giorgos needs his company's position on an issue written up in an order he can follow quickly. Running `/brief topic [query]` from the legal plugin in Anthropic's anthropics/knowledge-work-plugins repository gives a brief with a fixed layout. The `/brief` skill's Topic Brief template has seven sections.

Summary opens with a 2-3 sentence executive summary. Background supplies context and history from internal sources. Current State gives the organization's current position or approach, based on available documents. Key Considerations lists important factors, risks or open questions, and Internal Precedent covers prior decisions, memos or positions. Gaps names missing information and unavailable sources. Recommended Next Steps closes the brief with what the user should do with the information. For the position itself, Giorgos reads Current State, then checks Gaps.